A developer signed in to an organization from Claude Code may see fewer models to choose from, or may be required to sign in to Google Cloud or Microsoft Foundry the way Claude Desktop users do instead of using their own cloud credentials. Whether that sign-in is required varies with the version of Claude Code and the sign-in flow in use. Both behaviors trace to the **Connection** page of the Enterprise Admin Console: the first to **Model list**, the second to **Credential kind**.